**Q: I put a hook in my Claude Code settings. In what order does Claude Code decide whether to run it?**

A hook (a handler Claude Code runs automatically at a lifecycle point) goes through five stages. First the event fires, such as `PreToolUse` before a tool call. Second, the `matcher` is compared with the tool name. Third, the handler's optional `if` condition is evaluated. Fourth, the handler runs. Fifth, Claude Code acts on what the handler returned, for example blocking the call on a deny decision.

The two filters work as gates. When the matcher or the `if` condition doesn't match, Claude Code skips the hook and the tool call proceeds. With matcher `"Bash"` and `"if": "Bash(rm *)"`, `rm -rf /tmp/build` passes both gates, while `npm test` stops at the second.